**Is a reftable clone OK for pre-warming?**

*Our build image creates clones in git's `reftable` ref format. Runners use `--use-anthropic-git-proxy`. Compatible?*

No. Pre-warm the clone in git's `files` ref format instead. When a Claude Code self-hosted runner (public beta on Team and Enterprise plans) runs with `--use-anthropic-git-proxy`, it sanitizes the clone's `.git/` directory before each session. That cleanup keeps `.git/refs/` but removes the `.git/reftable/` directory. A pre-warmed clone, meaning one you supply yourself so the runner skips the cold clone, loses its refs in that step if it was created in `reftable` format. Change the image build so the clone at `<base-dir>/<repo-owner>/<repo>` uses the `files` format, and its refs survive the sanitizing.